`aws-external-anthropic:ListKeys` and `aws-external-anthropic:GetKey` together let an IAM principal view customer-managed encryption keys (CMEK) on Claude Platform on AWS. Adding a key is a different task with its own action, `aws-external-anthropic:RegisterKey`. Note the similarly named `kms:ListKeys`, which has the `kms:` prefix and another purpose: paired with `kms:DescribeKey`, it lets you pick the AWS KMS key from a list, an optional convenience during setup.